**Where to mark a plugin Installed by default or Required**

To give claude.ai members an organization's plugin with an availability like **Required** or **Installed by default**, the person running the rollout adds the plugin's repository and then chooses an availability for each plugin. On Team and Enterprise plans, this happens in **Organization settings > Plugins & skills**. The page name varies with the layout: in organizations whose settings show **Policy** as a separate page, the place to go is **Plugins**.